"How hard will it think if I set nothing?" asks a developer moving a meal-planning assistant from Claude Opus 4.7 to Claude Opus 4.8. Most user messages are quick swaps, such as rice for quinoa, while a few ask for a week of menus under a tight grocery budget.

Two launch behaviors of Claude Opus 4.8, reported on May 28, 2026, answer the question. First, the effort parameter defaulted to `high` across all surfaces, including Claude Code and the Messages API, so a request that left effort unset ran at `high`. Second, with adaptive thinking enabled, Claude Opus 4.8 triggered reasoning only when a turn needed it. That reduced wasted thinking tokens compared to Claude Opus 4.7 at the same effort level. The developer should enable adaptive thinking so that simple swaps need not carry unnecessary reasoning.